A sequencing technician is handed a spreadsheet of DNA concentrations with no note of the instrument behind it. Before standardizing the data, he would like the instrument family worked out from the file itself.

Anthropic's Bio-Research plugin contains the instrument-data-to-allotrope skill, which converts instrument data to Allotrope schemas and attempts to auto-detect the instrument type from what a file contains. Its pattern for NanoDrop files is the set of column headers "Sample Name", "Nucleic Acid Conc.", "A260" and "A280", together with 260/280 and 260/230 ratio columns. A spreadsheet with those headers and both ratio columns fits the NanoDrop pattern. The pattern is given for NanoDrop as a whole, while the skill lists separate native parsers in the allotropy library for NanoDrop One, NanoDrop Eight and NanoDrop 8000.